**Why are `user.email` and `user.account_uuid` missing from our Office agents spans? We use Amazon Bedrock.**

That is expected behavior, so your OpenTelemetry (OTEL) collector isn't dropping anything. Amazon Bedrock, Google Vertex AI, and gateway setups are direct provider deployments, which means the Office agents add-in authenticates against your own model provider rather than Claude.ai. In that mode the add-in has no Claude.ai user identity to record, so the spans it sends to a custom collector carry neither `user.email` nor `user.account_uuid`.

Those two attributes are what you filter on when users sign in through Claude.ai. On Bedrock you have to work out who ran a session by matching it against your identity provider's logs.